Not every call is guaranteed to produce a notification to your endpoint when a Claude Managed Agents session runs with async tools (beta, header `managed-agents-2026-04-01`). Some calls can happen without any webhook being sent for them. The feature affected is session webhooks, which remains supported in such sessions, so a missing delivery for one call doesn't mean that webhooks and async tools are incompatible.